**Which clouds let a retry redeem a refusal's token?**

Teams on AWS can do it through Claude Platform on AWS or Amazon Bedrock (also bedrock-runtime), teams on Google Cloud through either the Anthropic managed or the Google managed Claude Models, and others through Microsoft Foundry or the Claude API. One difference affects retries: because workspaces are absent from Amazon Bedrock and from the Google managed option, a token there belongs to the caller identity. On all of them the capability is a beta named fallback credit, enabled with `fallback-credit-2026-07-01`.